How does the Claude API know which earlier call to compare a new one against? A developer of a bicycle-repair chat asks this while trying to learn why prompt caching misses partway through a conversation. Cache diagnostics answers it by chaining response ids. The first request has no predecessor, so it opts in with a null value:

```json
"diagnostics": {"previous_message_id": null}
```

Each later request sets `previous_message_id` to the `id` of the response just before it. Turn 2 names the response from turn 1, turn 3 names the response from turn 2, and so on. The app therefore keeps one variable holding the latest `id` and overwrites it after every reply. In the Python SDK, null is written `None` and the argument goes to `client.beta.messages.create(...)`. The feature is stable on the Claude API and on Claude Models on Google Cloud (Anthropic managed), for supported models such as `claude-opus-5-6`.